**Q: Coming from another chat API, I'm hunting for a "system message" constructor to put at index 0 of my Go messages slice. How is this done for Claude?**

With the Anthropic Go SDK, the system prompt has its own field. `System` sits beside `Messages` in `anthropic.MessageNewParams`, and its type is `[]anthropic.TextBlockParam`, a slice of blocks that each have a `Text` value:

```go
message, err := client.Messages.New(context.TODO(), anthropic.MessageNewParams{
	Model:     anthropic.ModelClaudeOpus5_6,
	MaxTokens: 1024,
	System: []anthropic.TextBlockParam{
		{Text: "Be very serious at all times."},
	},
	Messages: messages,
})
```

A single instruction still goes in a slice, with one element. The `messages` variable, a `[]anthropic.MessageParam`, continues to hold the conversation turns.